`inferenceVertexOAuthClientId` turns on Sign in with Google in Claude Desktop on 3P, and whether Code sessions over SSH can use that sign-in depends on the setup. With Claude Models on Google Cloud and its default scopes, they use it. On Vertex AI, or with wider scopes, the token stays on the local computer. In that case each user runs this command on each Linux or macOS host:

```
gcloud auth application-default login --no-launch-browser
```